# Decision guide: steering Claude Sonnet 5 on frontend design

On open-ended frontend and design briefs, Claude Sonnet 5 might settle into one consistent default visual style. That house style reads well for some briefs. It can fit poorly for dashboards, dev tools, fintech, healthcare, or enterprise apps. Pick your response according to what you already know about the design.

**You only know what you dislike.** Instructions such as "don't use that color" or "make it clean and minimal" are weak tools here. They tend to move Claude Sonnet 5 to another fixed palette without producing variety. Use one of the next two approaches, both of which work reliably.

**You know the look you want.** Write a concrete alternative. Claude Sonnet 5 follows explicit specs precisely, so you can set the visual direction, hex palette, corner radius, typography, section structure, and hover transitions.

**You want different directions across runs.** Claude Sonnet 5 does not accept `temperature`, so the recommended method is to have it propose options first. This breaks the default and puts the choice with the user:

```text
Before building, propose 4 distinct visual directions tailored to this brief (each as: bg hex / accent hex / typeface, plus a one-line rationale). Ask the user to pick one, then implement only that direction.
```

**The output looks generic.** Users call such patterns the "AI slop" aesthetic. A short `<frontend_aesthetics>` directive in the system prompt works well alongside either approach. It bans overused fonts (Inter, Roboto, Arial, system fonts), cliched color schemes (particularly purple gradients on white or dark backgrounds), and predictable layouts. It asks for unique fonts, cohesive colors and themes, and animations. The frontend-design skill in the anthropics/claude-code GitHub repository treats the subject more fully.